Two nearly identical incidents puzzle the developer of a used-car valuation tool. In both, a message followed an error, yet it ended the background lookups only once.

In Claude Managed Agents (beta) sessions with async tools, the agent's tool calls run in scripts, and after certain stops the next message ends those scripts. On the primary thread, that stop is an `exhausted` error from outside a model request. Three conditions apply:

- The message must arrive before the thread goes idle.
- A script that waits only on you, such as for a confirmation, stays open.
- An error that comes as a thread starts to run again doesn't follow this rule.

Timing is therefore the first thing to check. Subagent threads are broader: after any stop except the budget, the next message to that thread ends scripts, under the same conditions.